The on-call engineer for a restaurant menu-writing service needs a runbook: which token-renewal failures may be run again, and which may not? The service bills restaurant groups through Linked billing (Claude Platform OAuth, in beta) and uses `refresh_connection()` from Anthropic's Python refresh sample.

The exception type gives the answer. `RefreshOnHoldError`, a class that the sample defines, means the refresh token must not be sent again, because resending it can end the customer's link. Don't catch it to try again. Later calls for that customer fail the same way, and the stored `hold_reason` shows why.

```python
class RefreshOnHoldError(Exception):
    """The refresh token must not be sent again. Don't catch this to try again."""

    new_tokens: ConnectionTokens | None = None  # the sample's token record
```

If `new_tokens` is set, only the write to the secret store failed, and those tokens need storing. `httpx2.HTTPStatusError` is the other case: `auth.claude.com` refused the request but kept the refresh token usable, so it can go out again after a wait or a fix.